**Q: Checking my memory of `/feature-dev`: it goes discovery, then exploring the codebase, then questions, then architecture. Do I have the order right?**

Yes, that is the order of the first four phases. Anthropic's Feature Development Plugin runs a 7-phase workflow through the `/feature-dev` command, and it opens like this:

1. Phase 1, Discovery: understand what needs to be built.
2. Phase 2, Codebase Exploration: understand relevant existing code and patterns.
3. Phase 3, Clarifying Questions: fill in gaps and resolve all ambiguities.
4. Phase 4, Architecture Design: design multiple implementation approaches.

The remaining three phases are Implementation, Quality Review and Summary.